# Three text formats inside one Claude support prompt

A reader who opens `config.py` in Anthropic's Acme Insurance chatbot (Claude API, Python, Claude Opus 5.6) can tell each kind of prompt content by its markup. Product facts, sample chats and rules each have their own format.

**Product facts use `<static_context>` tags.** Car insurance and electric car insurance are separate triple-quoted constants. This is an excerpt from the first:

```python
STATIC_CAR_INSURANCE = """
<static_context>
Car Insurance Coverage:
Acme's car insurance policies typically cover:
1. Liability coverage: Pays for bodily injury and property damage you cause to others.
...
</static_context>
"""
```

Items 2 through 5 are collision, comprehensive, medical payments and uninsured/underinsured motorist coverage. A bulleted list of options follows: rental car reimbursement, roadside assistance, new car replacement.

**Sample chats use numbered tags and speaker labels.** A single constant, `EXAMPLES`, holds all five exchanges. Every exchange opens with a tag like `<example 2>` and closes with the matching `</example 2>`. `H:` marks the customer's message and `A:` marks the assistant's answer.

```text
<example 2>
H: Hi, what are your business hours?

A: Our business hours are Monday to Friday, 9 AM to 5 PM EST.
...
</example 2>
```

**Rules use an untagged numbered list.** A support prompt should spell out dos and don'ts for customer interactions in addition to showing examples, and brand guardrails or support policies are possible origins for them. Acme's rules live in `ADDITIONAL_GUARDRAILS`, whose first line is "Please adhere to the following guardrails:". The first two rules tie the bot to the catalog. Rule 1 restricts information to the insurance types in Acme's offerings. Rule 2 covers every other type, telling the bot to state politely that Acme doesn't provide that service.